**A colleague's script grabs `versions.data[1].id` after listing memory versions. Why index 1? Isn't that the second-oldest edit?**

It's the second most recent one. Claude Managed Agents returns a memory store's version history (beta) newest first, so index 0 is the latest version in the result and index 1 is the one before it. A version is the snapshot created each time a memory changes. In Python:

```python
versions = client.beta.memory_stores.memory_versions.list(
    store.id,
    memory_id=mem.id,
)
version_id = versions.data[1].id
```

The `memory_id=mem.id` filter limits the result to the single memory `mem`. Calling `client.beta.memory_stores.memory_versions.list(store.id)` without it returns history for the whole store, where index 1 may belong to a different memory.